**From token to live media in a macOS Zoom Video SDK app**

Getting a macOS user into a Zoom Video SDK session with video and audio running can be done in five stages. A video token comes first, through `tokenService.fetchVideoToken`. SDK initialization follows with `videoSDK.initialize(with: initParams)`, and after it comes the assignment `videoSDK.delegate = self`. The fourth stage is the call to `videoSDK.joinSession`. Media comes last:

```swift
try videoSDK.videoHelper.startVideo()
try videoSDK.audioHelper.startAudio()
```

That sequence is the one shown in the macOS Session Join Pattern, the Swift example in the Zoom plugin in anthropics/knowledge-work-plugins.